**Moving a project to a newer model with Claude Code**

After inheriting a library's catalog-tagging service, a developer started a spreadsheet of every place the code names an older Claude model, intending to edit each by hand. The service calls Claude in Amazon Bedrock on the `bedrock-mantle` endpoint. Claude Code can do the migration: its `/claude-api` command accepts a plain-language instruction to move the project's code to a newer Claude model.

```text
/claude-api migrate this project to the latest Claude Opus model
```

Claude Code should be on its latest version when used with Claude in Amazon Bedrock, and `claude update` upgrades it. Amazon Bedrock sets access criteria per model. Claude Opus 5.5 (`anthropic.claude-opus-5-5`), for example, is not marked open, so check Amazon Bedrock model access in the AWS console before deploying.